# How to set up an MCP App project by hand in TypeScript

An MCP App is an interactive UI built on the Model Context Protocol from a tool and a resource. An AI coding agent with the `create-mcp-app` skill can scaffold one for you. Manual setup is the route for developers who aren't using such an agent, or who want to see how each piece fits. You need Node.js 20 or higher.

**Step 1: lay out the files.** Keep server code and UI code apart:

```
my-mcp-app/
  package.json
  tsconfig.json
  vite.config.ts
  server.ts
  mcp-app.html
  src/
    mcp-app.ts
```

The file `server.ts` registers the tool and serves the UI resource. The page `mcp-app.html` and the module `src/mcp-app.ts` make up the interface.

**Step 2: install the dependencies.** The first command adds the runtime packages, and the second adds the development tools.

```bash
npm install @modelcontextprotocol/ext-apps @modelcontextprotocol/server @modelcontextprotocol/node @modelcontextprotocol/express express cors
npm install -D typescript vite vite-plugin-singlefile @types/express @types/cors tsx
```

**Step 3: configure the project.** In `package.json`, turn on ES module syntax with `"type": "module"` and add two scripts. The `serve` script relies on `tsx` to execute the TypeScript server.

```json
{
  "type": "module",
  "scripts": {
    "build": "vite build",
    "serve": "npx tsx server.ts"
  }
}
```

The `tsconfig.json` file targets `ES2022` and uses ESNext modules with bundler resolution, a combination that works well with Vite. Its `include` array picks up the server in the project root and the UI code in `src/`.

```json
{
  "compilerOptions": {
    "target": "ES2022",
    "module": "ESNext",
    "moduleResolution": "bundler",
    "strict": true,
    "esModuleInterop": true,
    "skipLibCheck": true,
    "outDir": "dist"
  },
  "include": ["*.ts", "src/**/*.ts"]
}
```

This step also covers `vite.config.ts`, which tells Vite how to bundle `mcp-app.html`.

**Step 4: implement the app.** With structure and configuration in place, write the server and then the UI.